**Q: `hard_disqualifier_stopped` is true on my intake form. Meaning?**

On the intake form of the claude-for-manufacturing plugin, `hard_disqualifier_stopped` is a required boolean. It is true when the constraint check ended the sequence before questions for the customer were drafted.

The related detail sits in `constraint_violations`, which is required whenever the form's `recommendation` is set. Each entry there lists the constraint, the requested value, the plant capability, the source and `is_hard_disqualifier`. A stopped sequence is not a decline: the recommendation that the `customer-inquiry-intake` skill produces is always `draft`, and only an estimator moves `bid_decision_state` to `confirmed` or `declined`.